**Keeping the interface next to the discussion**

Sending someone a link to a separate web page pulls them out of the chat. They change tabs, may lose track of where they were, and later have to recall which thread a dashboard came from. Rendering the interface within the conversation itself avoids those problems, since the UI stays beside the messages that produced it. In the Model Context Protocol (MCP), this benefit is called context preservation, and it is one reason to build an MCP App, an interactive interface rendered in the chat, instead of a standalone web app.